"Can you trust what AI tells you?" is a tutorial on Claude Academy, delivered as a video with a running time of 5 minutes. Its subject is how much trust a person should place in the answers an AI gives. Within that short length, it covers the two ways answers go wrong, which it names as hallucination and sycophancy, and how viewers can set their own level of scrutiny.